**From genetic signal to potential therapy: Joseph Powell's research at the Garvan Institute**

Professor Joseph Powell of the Garvan Institute of Medical Research told Anthropic that his research addresses one key challenge, which is how the genetic differences between people functionally act to cause disease. He gave two uses for the answer. It can guide the right therapies to patients and, most importantly in his view, it can speed up the identification of new targets for drug development.

The work rests on a very large dataset. Powell's team generated genomic information on individual cells from tens of thousands of people, which came to hundreds of terabytes, and it was using AI tools to accelerate the analysis.

That analysis, Powell said, had identified the specific mechanisms by which about 40% of all disease genetic factors act at the level of individual cells. Treatments already on the market address some of those mechanisms. In the vast majority of cases, by his account, no such treatment exists.

Claude's role came after those findings. Powell said the team was using Claude to accelerate how it takes its results, identifies and informs experiments, and designs new treatments for the targets it has discovered. In his words, "It's a dramatic speed-up in the time it takes to go from a genetic signal to a potential therapy."

Powell also offered a personal forecast based on the acceleration he had seen where genomics and AI intersect. He said he was confident that effective treatments will be available for the vast majority of diseases affecting society today by the time his son, then in primary school, is an adult.